An IT administrator is preparing colleagues to bring their claude.ai projects into Claude Desktop on third-party (3P), which uses the organization's inference provider. Many have written instructions in both places under the same project name, and she doesn't want the claude.ai wording to vanish when they combine projects.

The app version decides the outcome of **Merge into existing**, the option that folds an imported duplicate into the existing project. In Claude Desktop 20.10192.0 or later, the imported instructions are shown in the existing project for review and acceptance, even when that project has instructions of its own. Before 20.10192.0, the merge deletes the imported instructions in that case.

She therefore confirms that each computer runs 20.10192.0 or later before anyone merges two projects that both have instructions.